A developer at an accounting software vendor is designing a database table to record each encryption key his service registers with Anthropic. He needs to know which fields come back and which columns must allow nulls.

Create External Key, the beta Claude API endpoint `POST /v1/organizations/external_keys`, returns a `BetaExternalKey` object with these fields:

- `type`, with the value `"external_key"`
- `id`, the config's identifier
- `attachment`, showing whether any workspace uses the config to encrypt its data
- `created_at` and `updated_at`, date-time strings
- `display_name`, null if none was set
- `geo`, the data residency geo
- `provider_config`, the KMS provider identity and auth coordinates for AWS, Google Cloud or Azure
- `user_profile_id`, null if the key is not bound to a user profile (which represents one of your customers)

He makes the `display_name` and `user_profile_id` columns nullable.